An online furniture store gave its returns agent a home-grown order lookup. In testing, the agent goes quiet partway through a request, and the developer waits for it to pick up again. It stays paused.

In Claude Managed Agents, a `session.status_idle` event whose `stop_reason.type` is `requires_action` signals that the session has paused for a tool call. Two kinds of call can be answered by your code alone: a custom tool call, such as the order lookup, and a request to confirm a tool call. A loop that merely prints `agent.message` text leaves these open, so the store's application has to answer them.

Check which call caused the pause first. On a self-hosted server, `requires_action` also appears when no worker has taken a call to a tool such as `bash` for about 3 minutes. That pause ends when a worker returns the result.